In the Go SDK, the worker's tool call limit is the fallback, or backstop, that ends a hung call to a wrapped MCP server on a self-hosted sandbox in Claude Managed Agents (beta). A wrapped MCP server is one whose tools the worker calls through an MCP client. With no timeout on that client, the limit fires after 325 seconds and the call becomes an error tool result.